The Claude Agent SDK (software development kit) packages the agent loop behind Claude Code as a library. With it, an investment firm's developers can build their own agents for research, risk, reconciliation, or surveillance. Anthropic's guide "The AI investment firm" describes these as agents that work with the firm's data and follow its methods.